**Q: What is the frontend-design skill in Anthropic's official plugins repo for?**

It gives Claude guidance on visual design. The skill is the file `plugins/frontend-design/skills/frontend-design/SKILL.md` in the GitHub repository anthropics/claude-plugins-official, and its own description reads: "Guidance for distinctive, intentional visual design when building new UI or reshaping an existing one." That wording covers two situations: creating an interface from nothing and reworking one that already exists. The description names three things the skill helps with, which are aesthetic direction, typography, and making choices that don't read as templated defaults.